**Why does a harmless `X-Client-Version` header in our managed `ANTHROPIC_CUSTOM_HEADERS` need approval? It's just a label!**

Claude Code's check on an `ANTHROPIC_CUSTOM_HEADERS` value delivered through server-managed settings (Team and Enterprise configuration fetched from Anthropic's servers) looks for words within each header name. `X-Client-Version` includes both `client` and `version`, and that match makes it require the user's approval in sessions where Claude Code shows the security approval dialog.

Two other things cause a line to need approval: a name that isn't a valid HTTP header token, and a value holding a character that HTTP headers can't carry. This value-based check arrived in Claude Code v2.1.251; earlier versions applied any `ANTHROPIC_CUSTOM_HEADERS` value without the dialog.